**Q: I set `stream` to true in the Python SDK and now I'm getting raw events I have to stitch together by hand. Am I doing this the hard way?**

Yes, a bit. With `stream: true`, the Claude Messages API sends the response piece by piece as server-sent events, and the SDKs hand you that raw event stream as is. In the Python SDK, and likewise in the TypeScript and Ruby SDKs, the recommended approach is `messages.stream()`. That helper switches on `stream` for you and gathers the incoming events into the final message, so you don't need to assemble it yourself. Setting `stream: true` directly still works when the raw event stream is what you actually want.